**Troubleshooting: Skills Do Not Seem to Work in Claude**

Skills are folders of instructions, scripts, and resources that Claude loads for specialized tasks. When they appear to be missing or unused, check the following points in order.

**1. Is code execution enabled?** The skills feature requires code execution, so confirm this setting first.

**2. Is your plan covered?** Skills are available to users on the Free, Pro, Max, Ultra, Team, and Enterprise plans. A Free user does not need to upgrade to get the feature, but code execution must still be enabled.

**3. Are you working outside the Claude apps?** Claude Code supports skills too. On the API, skills are in beta and are open to all API users who use the code execution tool. An API integration that is meant to use skills should therefore be checked for that tool.

**4. Can you not find which skills exist?** Go to the skills page, click "+", and choose "Browse skills". This opens the directory where you can discover what is available.

**5. Did Claude answer without using a skill you have?** This can be expected behavior. Skills work through progressive disclosure, which means Claude reviews the available skills when it receives a task, loads the ones it determines are relevant, and applies their instructions. A skill for structuring meeting notes has no bearing on an unrelated question, so it is not loaded for that question. Claude brings in the information the task needs, an approach that helps prevent context window overload.